Delegation, Description, Discernment, and Diligence are four ideas that a student can apply when interacting with AI. Together they are known as the 4D Framework. On Claude Academy, the course that brings these four Ds into the context of student life is AI Fluency for students.